**Seeing how Slack defaults affect a Claude Tag workspace**

The settings that apply in a Slack workspace under Claude Tag depend on what the workspace stores and on the organization's Slack defaults. Sending `include_inherited=true` returns the applied result in `settings`, and the call fails with 503 rather than resolve against a settings level that could not be read. Leaving the parameter off returns only the workspace's stored values, where null means the setting is inherited. Either read goes through Get Slack Workspace in Anthropic's beta API, `GET /v1/organizations/claude_tag/slack_workspaces/{id}`.